The working folder for account tracking in Claude Cowork is a single folder on your machine that holds the files for the task, such as the usage export, the success plan and the latest NPS responses. After dragging the files in, point Cowork at the folder. Cowork reads its inputs from there and writes the account health summary back to the same place. An example is Accounts / Northwind / health, containing usage-export-apr.csv, success-plan.docx and nps-responses-q1.csv.